Who are the key executives at a company, what function does each hold, and what influence do they have over budget? Draup files those questions under "Buyers", a category that also takes in executives who recently arrived at the account or exited it. Sellers get this information, grounded in Draup's proprietary data, from the Claude marketplace plugin named Draup for Sales.